A developer who has built an MCP server may want to know whether a large language model can actually use it to answer realistic, complex questions with nothing but the server's tools. Tests of that kind are called evaluations, and Anthropic publishes guidance on writing them in its anthropics/skills repository on GitHub. The document is titled MCP Server Evaluation Guide, and its path inside the mcp-builder skill is `skills/mcp-builder/reference/evaluation.md`.